# Decision guide: is this check a finding in the Anthropic SDK for Rust?

REVIEW.md, the review instructions in Anthropic's anthropic-sdk-rust repository, tells reviewers which findings to report as "Important". These questions sort out checks and validation.

**1. Does the change repeat the API's validation on the client, or validate, reorder, default or drop part of a request the caller built?** Either one is Important. So is code that fails on an enum member, union variant or field that this SDK version does not know.

**2. Does it add a runtime check of an API response (a model's tool input included), or a runtime type check of input the caller's types cover?** If the code could go on without the check, report it. A clearer error for a value that would fail anyway does not justify it, and neither does being more idiomatic or more robust. The rule does not cover four cases:

- a null check on an optional value
- a value that decides a security or permission question
- a tool runner parsing a model's tool input into the tool's declared type
- reading into an error body that may not be an object, where that read would otherwise throw, with the fields it reads passing through as-is

**3. Is such a check, or client-side validation, missing?** Say nothing, and do not propose one as an idiom or for robustness. Only the security-or-permission case and the error-body case are exceptions. What an application can do to its own process, credentials or telemetry also goes unreported.

**4. Is it one of three accepted Rust patterns?** No report is due for a `_` arm that passes over kinds of block or event the code has no use for, for `clone` of a `Client` or resource handle, or for reading a `serde_json::Value` by key, which gives `null` and does not panic.